Nadia administers developer tooling and gets a confused report: one engineer says Claude Code put a page on claude.ai with no confirmation, while another says it stopped and asked first. She wants to know which one is the bug.

Both can be correct for Claude Code artifacts, the live web pages published from a session to a private URL. Depending on the permission mode, a new artifact that Claude publishes in response to a prompt the user typed can go through without a permission prompt. Outside `bypassPermissions` mode, though, certain publishes need the user's approval, or the classifier's review in auto mode. Examples include a first publish in plan mode, a publish that declares runtime capabilities such as connector calls, and changes to an artifact shared publicly. Nadia should compare the two engineers' permission modes and what each page was doing.